Retrying with exponential backoff, that is, with progressively longer waits between attempts, is how the Zoom plugin for Claude handles one failure in Zoom Apps SDK camera mode. The problem is one of timing, since the app makes its call while a component called CEF is not ready. The call affected is `drawImage`, and the plugin points to a camera-mode example for the retry pattern.